Some Claude API requests produce results that nobody is sitting and waiting for, such as a scheduled job. If those requests currently go through the standard tier, half of what they cost is the most that moving them to batch processing can save. For example, $400 a month of such traffic gives at most $200 in savings, however large the rest of the bill is. That 50% figure, applied only to standard-tier traffic that can wait, is the batch ceiling used when ranking cost levers.